A weather-briefing service for sailors logs the settings behind every generated forecast summary. Its requests to the Claude API never set effort, so the logging code simply records `medium` for every model. Then the team adds Claude Fable 5.2 to the rotation.

That log entry is now wrong for one model. The effort parameter steers how much a model thinks, and its default on the Claude API varies:

| Model | Default effort |
| :-- | :-- |
| Claude Fable 5.2 | `high` |
| Claude Opus 5.6 | `medium` |
| Claude Sonnet 5.6 | `medium` |
| Claude Haiku 5.5 | `medium` |

The team can log the default per model or set effort explicitly on each request. If the rotation later includes a model that is listed without a default effort value, that model does not support the effort parameter.